Priya coordinates volunteers at a food bank. She wants an app where volunteers log in, record the shifts they worked, and upload signed waiver forms. Her worry is that an assistant will start producing code before anyone has decided where all that information is kept.

The Control Plane plugin for Claude orders the work the other way around. According to its Claude marketplace listing, when an app keeps records, files, or sign-ins, it plans the database, the storage, and the sign-in with the user before writing any code. Priya's app meets all three conditions: shift logs are records, waivers are files, and volunteer accounts are sign-ins. The planning is done with her, so she takes part in those three decisions first, and the code comes after them.